A market analyst has a habit of searching in her browser and pasting the results into Claude, because she assumes that only the heavier working modes can look things up online. Her company's administrator, who runs Claude Desktop on third-party (3P), wonders whether quick conversations need a separate search setup.

They don't. Web search is one of the capabilities of Chat, the surface in Claude Desktop on 3P for quick questions and drafting. It has the same options as in tasks and Code sessions, and it follows the same approval rules as tasks.

Availability has one condition: web search depends on the organization's inference provider or on a configured search server. If the analyst's Chat conversations can't search, the administrator should check those two things. Once one of them supplies search, she can ask Claude to look things up directly.